After Claude Code has read files, made edits, or run bash commands, you may want a more detailed look at that activity. Those actions are tool calls, and every one of them shows up in the transcript. To expand to the verbose, full version of the transcript, press Ctrl + O. As with all Claude Code shortcuts, there can be slight variation between terminals and IDEs, and `?` inside a session shows what applies to yours.